A company whose staff use more than one business email domain can let each of those domains find and join its Claude Console organization at sign-up through organization discovery, provided single sign-on (SSO) is off. Every extra domain has to be put on the list, verified, and switched on with the Discoverable toggle. Two kinds are excluded from the list: .edu domains and personal email domains like Gmail. An Admin starts the process on the Security page by clicking "Add domain" under Domains.